**Evaluation plan for adopting Claude Opus 4.8 in a document-analysis service**

Our service calls the Claude API to read reports and charts and to carry out long, multi-stage analyses. That matches the areas where Claude Opus 4.8 is particularly strong: knowledge work, vision, memory tasks and long-horizon agentic work.

**Trial 1: unchanged prompts.** Prompts written for Claude Opus 4.7 perform well on Claude Opus 4.8 without edits, so the baseline run uses them as they are.

**Trial 2: answer length.** Claude Opus 4.8 has no fixed default verbosity. It estimates how complex a task is and sizes the answer to fit. We will record lengths separately for two request types, because a lookup such as "What was the third-quarter total?" will usually get a shorter reply, while an open-ended request such as "Assess this company's strategy" will usually get a much longer one.

**Trial 3: effort sweep.** The effort parameter tunes intelligence against token spend, so lower settings are quicker and cheaper but less capable. We will run the same test set at `max`, `xhigh`, `high`, `medium` and `low`. This trial gets the most time, as effort is likely to matter more for Claude Opus 4.8 than it did for earlier Opus models.

**Precondition for the top two levels.** Runs at `xhigh` and `max` need a generous max output token budget, so that thinking, tool calls and subagent work all fit. We start at 64k tokens and tune from the results.

**Reading the `max` results.** On Claude Opus 4.8, `max` can improve performance in some use cases, and our most demanding analyses are the right place to test it. We will compare quality against tokens to spot diminishing returns, and inspect transcripts for overthinking, which this level is sometimes prone to.